Subpoena-triage, from the litigation-legal plugin of Anthropic's claude-for-legal repository, warns that subpoena practice varies materially. Federal practice under FRCP 45 (Federal Rule of Civil Procedure 45) differs from state equivalents, and state-to-state variants, local rules, court-specific standing orders and the subpoena type (trial, deposition, document production) all matter. The skill says these change objection deadlines, place-of-compliance limits, privilege-log requirements and cost-shifting. It therefore calls each rule it outputs a starting-point heuristic, whose currency and local variant must be confirmed before anyone asserts it in writing.